Dele, a platform engineer, wants his open Claude Code session to carry on without him. For one job it should continue right after each turn, for another on a timer, and for a third under his own script's control.

Claude Code has three approaches, chosen by what should start the next turn:

* `/goal` sets a completion condition. The next turn starts when the previous one finishes or, in an interactive session, when an idle check-in or automatic retry comes due. It stops when a model confirms the condition met or judges it impossible, when a turn fails on an error Dele must fix, or on `/goal clear`.
* `/loop` starts a turn when a time interval elapses, and runs until he stops it or the loop ends on its own.
* A Stop hook starts a turn when the previous one finishes, and his own script or prompt decides when to stop.